**Leaving ANTHROPIC_API_KEY unset for subscription use in Claude Code**

`ANTHROPIC_API_KEY` should stay unset for anyone who wants Claude Code to run on a Claude subscription. With the environment variable absent, work draws on the usage included in the subscription and no unexpected API charges arise. Users who occasionally need a specific API key are advised to set the variable temporarily, only at the times when that key is actually needed.